A draft AI usage policy has to look like a draft, and three features do that work: the header ("DRAFT FOR INTERNAL LEGAL REVIEW — NOT FOR DISTRIBUTION"), the reviewer note, and the `[review]` flags on choice points. None of them may be toned down. Since the document is untested and only begins an attorney's review, it also carries no promise of legal sufficiency. Claude receives these instructions from policy-starter, a skill in the ai-governance-legal plugin of Anthropic's claude-for-legal repository.